**The path `/roles/{roleId}/members`**

`/roles/{roleId}/members` is where the Zoom Accounts API manages who holds a role. `GET` lists the members in a role (`roleMembers`) and `POST` assigns a role (`AddRoleMembers`). Unassigning a role uses `DELETE` on a longer path that adds `memberId` (`roleMemberDelete`).

```http
GET /roles/{roleId}/members
POST /roles/{roleId}/members
DELETE /roles/{roleId}/members/{memberId}
```

The Accounts reference file of the Zoom plugin's rest-api skill, in Anthropic's knowledge-work-plugins repository, lists all three under the Roles tag.